**Q: I'm building a lookup table of readable labels for Claude org setting changes. What are the identifiers for LTI course projects and inline visualizations?**

Map `"lti_course_projects_enabled"` to the LTI course projects setting and `"inline_visualizations_enabled"` to the inline visualizations setting. These strings are the `type` values of objects in the `updates` array of a `ClaudeOrganizationSettingsUpdated` activity, which the Compliance API returns from `GET /v1/compliance/activities`. Neither identifier has a `claude_` prefix.

```json
{
  "type": "inline_visualizations_enabled",
  "previous_value": false,
  "current_value": true
}
```

The LTI course projects update has the same fields. In both, `current_value` and `previous_value` are optional and hold a boolean or null, so your table can render them with the same before-and-after logic.